Installing mods from the anthropics/claude-code-playground repository, rather than trying one for a single session, takes two steps on Claude Code 2.1.287 or later. Mods are plugins with a hooks module. Working in the repository's `claude-code/mods` folder, first register that folder as a local marketplace:

```bash
claude plugin marketplace add ./
```

Next, run an install command for every mod chosen, such as:

```bash
claude plugin install token-weather@claude-code-playground-mods --scope user
```

The part after the `@` is the marketplace's name, `claude-code-playground-mods`.